**Q: I've written skills before. Am I right that an owner-built skill from `build-agent` is held to the same bar as the ones Anthropic ships in the Small Business plugin?**

Yes. The `build-agent` skill says a new skill must meet the same requirements as every shipped skill, and it lists five:

- The name and folder match, in lowercase with hyphens.
- The description says what the skill does and when to trigger it, written in third person.
- There is a real fallback for when a connector is missing.
- Anything consequential has approval gates, where the owner must approve before it proceeds.
- The skill never invents a number, and missing data is reported as missing.